Claude Tag, which brings Claude into Slack on Team and Enterprise plans, offers model options that include Opus and Sonnet models. The exact versions come from the models your organization allows, so a given Opus or Sonnet model appears only when your organization permits it. You choose among these options by asking Claude in plain language, for example by requesting the latest Opus, and the footer of each reply names the model that handled it. Third-party deployments and individual plans don't have this feature.